**Q: I've been treating the `description` on a Managed Agents memory store as a label for my teammates, like "Sam's test store." Does the text matter?**

It matters, because the agent reads it. In Claude Managed Agents memory stores (public beta), which hold text documents that persist across sessions, the `description` is passed to the agent so it knows what the store contains. Write it for the model, not for humans. "Sam's test store" says nothing about the contents, while a description naming the kind of information inside does. In Python:

```python
store = client.beta.memory_stores.create(
    name="User Preferences",
    description="Per-user preferences and project context.",
)
```

Stores support `update`, as long as they have not been archived.